`workspace_policy_violation` can be returned by the Admin API when you detach a customer-owned bucket from a workspace in Enterprise Frontier Safeguards (EFS, in beta). Two organization policies can trigger it: one that requires customer-owned storage, and one that requires Anthropic Human Review to be off. If your organization's policy has either requirement, change the policy before sending the detach request.